Before approving an upgrade, the lead of a screenplay-feedback service wants to know what her team gains and what shifts underneath it when Claude Opus 5.6 replaces the legacy Claude Opus 4.6.

| | Claude Opus 4.6 | Claude Opus 5.6 |
| :-- | :-- | :-- |
| Context window | 1M tokens | 1M tokens |
| Max output | 128K tokens | 128K tokens |
| Input / output price per million tokens | $5 / $25 | $4 / $20 |
| Reliable knowledge cutoff | May 2025 | October 2026 |
| Thinking | Adaptive (extended deprecated) | Adaptive (always on) |
| Default effort | `high` | `medium` |

The token limits match, prices are 20% lower, and knowledge extends later. Two behaviors need testing. Adaptive thinking, where the model decides how much to think, is always on in Claude Opus 5.6. The effort parameter that steers it defaults to `medium` on the Claude API instead of `high`.